Four `GET` routes sit under `/v1/environments/{id}/work` for Claude Managed Agents environments on Claude Platform on AWS, and they do not all share an IAM action. The odd one out is `/work/poll`, which needs `ProcessEnvironmentWork`. The remaining three are plain reads: `/work` itself, a single work item at `/work/{work_id}`, and `/work/stats`. An operator who should look at those three without being able to poll needs the same action that reads the environment at `GET /v1/environments/{id}`, namely `GetEnvironment`.